After a bad deployment, the logs of Mei's delivery-tracking service swell with thousands of near-identical entries. She is building a daily job that passes production errors to Claude for fixing, and her first draft simply forwards everything from the past day.

Her job is an automated debugging workflow: a GitHub Action that fetches 24 hours of CloudWatch logs with the AWS CLI and lets Claude attempt fixes. Two setup measures apply to her case. First, she should set reasonable limits on the number of errors processed, so that the material stays within context windows, meaning the amount of content the model can take in at once. Second, she should include logic to deduplicate similar errors, so that a failure repeated many times is handled as one unique error. Claude then attempts a fix for each unique error, and the workflow opens a pull request.